# Worked example: from one beta message to a beta batch in the Anthropic Python SDK

A developer has a script that sends single requests through the beta namespace of the Anthropic Python SDK and now wants to follow a message batch through its life. In the code, `client` is an SDK client and `**params` holds a request's keyword parameters.

The starting point is `client.beta.messages`. Its `create(**params)` posts to /v1/messages and returns a `BetaMessage`, while `count_tokens(**params)` posts to /v1/messages/count_tokens and returns `BetaMessageTokensCount`. The non-beta `client.messages.create` and `client.messages.count_tokens` reach the identical paths but return `Message` and `MessageTokensCount`.

Batches sit one level down, at `client.beta.messages.batches`:

```python
def submit(client, **params):
    # POST /v1/messages/batches -> BetaMessageBatch
    return client.beta.messages.batches.create(**params)

def check(client, message_batch_id):
    # GET /v1/messages/batches/{message_batch_id} -> BetaMessageBatch
    return client.beta.messages.batches.retrieve(message_batch_id)

def collect(client, message_batch_id):
    # GET /v1/messages/batches/{message_batch_id}/results
    return client.beta.messages.batches.results(message_batch_id)
```

`check` and `collect` take the same ID but answer different questions. The first returns the batch object. The second returns the batch's results as a `JSONLDecoder[BetaMessageBatchIndividualResponse]`.

Three more methods complete the set. To cancel, the script calls `cancel(message_batch_id)`, a POST to /v1/messages/batches/{message_batch_id}/cancel that returns a `BetaMessageBatch`. To browse batches, it calls `list(**params)`, a GET on /v1/messages/batches that returns `SyncPage[BetaMessageBatch]`. To delete one, it calls `delete(message_batch_id)`, a DELETE on /v1/messages/batches/{message_batch_id} that returns `BetaDeletedMessageBatch`.